**A late scan verdict arrived, yet the plugin's timestamp is unchanged**

A content scan result that changes on its own does not bump a plugin's modification time in the Claude Enterprise Plugins API, and neither do edits to shares or installation settings. The time does move for a different served version, for the moment of pinning (`served_version_pinned` turning permanently from `false` to `true`), and normally for a newly stored version. Storing a waiting version may not move it; serving that version does. These rules govern the `updated_at` field.